**Q: Anthropic's Marketing plugin lists both Canva and Figma. My reading is that Canva is for making assets and Figma is for getting at existing design files. Is that right, and what about Slack, Notion and Klaviyo?**

That reading is right. Each of these is an MCP server, an integration that links the plugin to an outside tool, and each has its own role:

- **Canva** is for creating and editing design assets.
- **Figma** is for accessing design files and brand assets.
- **Slack** is for sharing drafts, reports and briefs with your team.
- **Notion** is for accessing briefs, style guides and campaign documents.
- **Klaviyo** is for drafting and reviewing email marketing sequences and campaigns.